The first draft a museum volunteer got back for a tour outline was bland enough to fit any gallery. Her second attempt produced a history essay, which missed the point entirely. Anthropic's guide "Best practices for prompt engineering for 2026" treats these as two problems with separate fixes.

For a response that is too generic, the guide says to add specificity, examples or explicit requests for comprehensive output, for instance by asking the AI to "go beyond the basics." Its own illustration expands "Create an analytics dashboard" with "Include as many relevant features and interactions as possible."

For a response that is off-topic, the guide says to be more explicit about the actual goal and provide context about why you're asking. The volunteer can name her exhibits, ask for a thorough outline, and explain that she will speak it aloud while walking visitors through the rooms.